`claude project purge` was the earlier name of the Claude Code command that deletes the state held for one project, such as its transcripts and auto memory. That name applied before v2.1.288. From v2.1.288 on, the command is `claude purge`, and it takes the project's path as in this example with a placeholder path:

```bash
claude purge ~/work/my-repo
```